**Predicting image dimensions before calling the Claude API**

To know the pre-padding dimensions Claude will work with, test candidate sizes against three conditions: width rounded up to a multiple of 28 is within the edge limit, height likewise, and the product of the 28-pixel counts is within the visual-token limit. A binary search over width finds the largest passing size. The Python function `resized_size` does this, using limits of (2576, 4784) for Claude 4.7 and later models and (1568, 1568) otherwise.

```python
import math

def resized_size(width, height, max_edge, max_tokens):
    def fits(w, h):
        return (math.ceil(w / 28) * 28 <= max_edge and math.ceil(h / 28) * 28 <= max_edge
                and math.ceil(w / 28) * math.ceil(h / 28) <= max_tokens)
    if fits(width, height):
        return width, height
    if height > width:
        h, w = resized_size(height, width, max_edge, max_tokens)
        return w, h
    aspect = width / height
    lo, hi = 1, width
    while lo + 1 < hi:
        mid = (lo + hi) // 2
        if fits(mid, max(round(mid / aspect), 1)):
            lo = mid
        else:
            hi = mid
    return lo, max(round(lo / aspect), 1)

resized_size(1920, 1080, 1568, 1568)  # (1456, 819)
```